**Q: One of the network secrets in my Claude Code cloud environment says "Not sent." Also, I added two keys for the same API host. Do both get attached?**

Start with the note beneath the secret. When the **Network secrets** list marks an entry **Not sent**, that note gives the reason and tells you what to do.

As for the two keys, they aren't both attached. Anthropic's agent proxy, which adds stored keys to requests after they leave the session's VM, sends only one secret for a host that two secrets share. So if both list `api.example.com`, a request to that host carries one of them. To change which hosts a secret covers, delete it and add it again.